`network.deniedDomainReasons`, the Anthropic Sandbox Runtime (srt) map that attaches an explanation to a denied-domain entry, has an extra delivery path for SSH destinations on port 22. An SSH client tunneled through a no-auth SOCKS ProxyCommand, such as BSD `nc -X 5`, receives an SSH disconnect before key exchange, and the description of that disconnect is the reason. OpenSSH prints it verbatim. Because OpenSSH truncates the text and escapes non-ASCII, such reasons should stay under about 400 ASCII characters and lead with the imperative.